**Q: `event.type == "agent.message"` is never true. Ruby SDK, Claude Managed Agents stream. Bug?**

No bug. The Ruby SDK gives you `.type` on a Managed Agents session event as a Symbol, and a Symbol doesn't equal a String with the same characters. Write `:"agent.message"`, with the leading colon. The usual shape is pattern matching on the type, with a final `else` for event types that your code doesn't handle:

```ruby
stream = client.beta.sessions.events.stream_events(session.id)

stream.each do |event|
  case event.type
  in :"agent.message"
    event.content.each { |block| print block.text }
  in :"session.status_terminated"
    break
  else
    # ignore other event types
  end
end
```

Every other branch follows the same rule, for example `:"agent.tool_use"` or `:"session.error"`.